**Decision guide: which credential belongs in a Claude Managed Agents vault?**

Claude Managed Agents (beta, header `managed-agents-2026-04-01`) keeps secrets in vaults, where Anthropic manages them for you. Each secret is stored as its own credential. Pick the kind by asking where the secret will be used.

**Is it for MCP, with OAuth?** Store an MCP OAuth credential. This kind has auto-refresh. It is also the kind that the validation operation targets: McpOauthValidate, called as `POST /v1/vaults/{vault_id}/credentials/{credential_id}/mcp_oauth_validate`, validates an MCP OAuth credential.

**Is it for MCP, with a fixed token?** Store a static bearer token, which is the other of the two MCP credential kinds that a vault accepts. Auto-refresh is a property of the OAuth kind, while the bearer token is static.

**Does the secret need to be placed into outbound requests?** Vaults are not limited to MCP. An `environment_variable` credential is substituted into outgoing requests at egress.

After storing any of the three, you can look it up with GetCredential:

```
GET /v1/vaults/{vault_id}/credentials/{credential_id}
```

What this call returns is the credential's metadata. In the Python and TypeScript SDKs the matching methods are `client.beta.vaults.credentials.retrieve` for that lookup and `client.beta.vaults.credentials.create` for storing a new credential, and the SDK sets the beta header on both.